**Q: I'm new to board paperwork. When Claude drafts with the corporate-legal `/written-consent` skill, what order does the main text follow, and what if the board is approving three things at once?**

The template in this skill, from Anthropic's claude-for-legal repository, moves from background to action to implementation. First come "WHEREAS" recitals, one or two sentences stating the relevant facts and why the board is being asked to act. Next, a "NOW, THEREFORE, BE IT RESOLVED" clause states the specific action being approved in precise language. "RESOLVED FURTHER" clauses follow with related or implementing resolutions, such as which officers may sign documents. For a multi-resolution consent like yours, the WHEREAS/RESOLVED block repeats for each additional action, so three actions produce three blocks.